Phrases such as "wire advanced," "sheath placed" or "device deployed" may be the only mention an operative report gives of a device. For that reason Claude reads the supply or implant log as well as the procedure narrative in any facility catheterization, endoscopy, interventional or implant case. Every single-use item consumed, including guide wires, introducers or sheaths, diagnostic or guiding catheters, leads, stents, closure or embolization devices and balloons, gets its own HCPCS C-code under hospital outpatient rules. Anthropic's `procedure-coding` skill, in the anthropics/healthcare repository, gives this instruction.